Thinking titles are a beta feature of the Claude Messages API. A thinking title is a short status line that states what Claude is working on, such as "Outlining the bulk copy and change capture step." The titles stream to the client while Claude is still thinking. An application can display them as they arrive, which lets its interface show progress through a long stretch of reasoning before the answer text begins.